Lot descriptions at an online auction house are streamed from Claude, and the cataloguing code needs the whole reply afterwards. Someone hand-built a promise that collects fragments from listeners and resolves at the end. It now needs extra branches for failures and for cancelled requests.

That wrapper can be deleted. In the Claude API's TypeScript SDK, `finalMessage()` yields the complete `Anthropic.Message` object even when the response is streamed. It handles completion, error and abort states internally, so `.on()` events should not be wrapped in `new Promise()`.

```typescript
const stream = client.messages.stream({
  model: "claude-opus-5-6",
  max_tokens: 64000,
  messages: [{ role: "user", content: "Describe lot 41: oak writing desk" }],
});

stream.on("text", (delta) => process.stdout.write(delta));

const finalMessage = await stream.finalMessage();
console.log(`Tokens used: ${finalMessage.usage.output_tokens}`);
```

The listener stays for live display, while `finalMessage()` supplies the finished object.